**Someone told me background sessions started from `claude agents` always run in auto mode, whatever settings.json says. Is that how Claude Code works?**

That was the earlier behavior, and Claude Code 2.1.143 changed it. Background sessions launched from `claude agents` now honor `permissions.defaultMode` from settings.json; before that release the value was overridden to auto mode. Version 2.1.143 also addressed what happens when a background session goes idle: after waking, it preserves the model and the effort level you had set. With that release, a session launched from `claude agents` respects your configured default permission mode, and background sessions keep their model and effort after idle periods.